The StubHub listing on the Claude marketplace, which lets users explore live events directly from Claude, provides three tools. Their names, in the order shown under the listing's Tools heading, are `event_search`, `fetch_listings` and `highlight_listing`. The listing is found at claude.com/marketplace/plugins/stubhub and gives the tools by name only.